**Worked example: assigning Code Review levels to two repositories**

Claude's Code Review lets Owners choose how thorough a review is through a setting called the review level, which can be Quick, Standard or Deep. The level is chosen separately for each repository, using the Review level menu in Code Review admin settings. Consider a hypothetical Owner who manages two repositories with different priorities.

*Repository one: internal scripts.* The engineers who maintain it want reviews back soon and want spending kept low, and they accept a less detailed look. Quick matches this case. Anthropic describes it as a lighter pass, and it is the fastest level and the one that costs the least. The Owner opens the Review level menu for this repository and selects Quick. The trade is depth, since a lighter pass is less thorough than Deep would be.

*Repository two: the main product service.* Its maintainers want the closest examination that Code Review offers and are willing to wait and pay for it. Deep fits here, as the most thorough pass available. The Owner selects Deep for this repository and expects two consequences: Deep takes the longest of the three levels, and it costs the most.

*Result.* The scripts repository gets the quickest and cheapest reviews, while the product service gets the most thorough, slowest and most expensive ones. Since the level is picked repository by repository, the Owner did not have to find one setting that suited both teams.